**Briefing: Rula on the Claude marketplace**

Rula appears on the Claude marketplace at claude.com as a connector, an integration that a person adds to Claude through the listing's "Add to Claude" link. Its purpose is to help the user find a mental health provider who takes their insurance. The listing's tagline reads: "Find a mental health provider who gets you, and takes your insurance."

**What it does.** With the Rula Connector, a user searches by specialty and by insurance carrier, then browses licensed mental healthcare providers who fit their needs. Rula says these providers can see a patient "as soon as tomorrow." That timing is conditional, because availability varies by location and insurance.

**Size of the provider pool.** Rula's listing says that people seeking therapy or mental health medication-management options can choose from 22,000+ providers with diverse backgrounds and specialties. The same caveat about location and insurance applies to this figure.

**Reported outcomes.** According to Rula, 95% of patients report making progress on the issues that brought them to Rula. This is Rula's own claim about what patients report, and the listing qualifies it: results may vary based on the patient, provider and individual patient conditions.

**Limit on use.** The Rula Connector is not for use in emergencies. Anyone experiencing emotional distress or a suicidal crisis is directed to call or text 988, and anyone facing a medical emergency is directed to call 911.